Simple lookups, summaries, quick replies, and lightweight automation that runs at high volume are a match for the Claude Enterprise model with Low token intensity, Claude Haiku. Everyday writing, analysis, and Q&A fit a fast model with Moderate token intensity, which also works as a default for groups handling large amounts of simpler work. That Moderate-intensity model is Claude Sonnet.